**Q: Can't stream in my setup. Other ways past the long-request error in `@anthropic-ai/sdk` (TypeScript)?**

There are two. The Anthropic TypeScript SDK refuses non-streaming Messages requests whose `max_tokens` is greater than 21,333, so the first option is to lower `max_tokens` to 21,333 or less.

The second is to set a `timeout`. Any value turns off the check, whether you set it on the client or on one request. The option takes milliseconds:

```typescript
await client.messages.create(
  {
    max_tokens: 30000,
    messages: [{ role: "user", content: "Hello, Claude" }],
    model: "claude-opus-5-6"
  },
  { timeout: 20 * 60 * 1000 }
);
```

Treat the `timeout` route as the last resort. Choose it only when you can neither stream nor reduce `max_tokens`.